Opening a document-analysis conversation so that later prompt cache misses can be explained takes a single Python call to the Claude API. The example below uses the Anthropic Python SDK with `claude-opus-5-6`, where `SYSTEM` holds the large document.

```python
client = anthropic.Anthropic()
SYSTEM = "You are an AI assistant analyzing a large document. <document>...</document>"

r1 = client.beta.messages.create(
    model="claude-opus-5-6", max_tokens=1024,
    cache_control={"type": "ephemeral"},
    system=SYSTEM,
    messages=[{"role": "user", "content": "Summarize section 1."}],
    diagnostics={"previous_message_id": None},
)
```

Prompt caching comes from `cache_control={"type": "ephemeral"}`. The last argument has no prior response to name yet, but including it gets this request fingerprinted for the next comparison, which is the opt-in to cache diagnostics.